**A conversation about keys entering a self-hosted sandbox**

Two engineers discuss their sandbox-per-session deployment of Claude Managed Agents (beta).

**Priya:** Our spawn script, the one the poller calls for each work item, has `ANTHROPIC_ENVIRONMENT_KEY` in its environment. Doesn't the worker need it?

**Tomás:** No. The worker in the sandbox authenticates with the work item's secret, so the key never leaves the host. Our launcher passes `ANTHROPIC_SESSION_ID`, `ANTHROPIC_WORK_ID`, `ANTHROPIC_ENVIRONMENT_ID`, `ANTHROPIC_BASE_URL`, and `ANTHROPIC_WORK_SECRET`. That holds for `docker run` and for anything we swap in. We never hand over the full environment.

**Priya:** Then traffic to `api.anthropic.com` can only be that session's.

**Tomás:** Not so. Code in the sandbox can use a Developer API key of its own. With it, the code can call features that contact other servers, the MCP connector for one, and send data out that way.

**Priya:** Would Anthropic's `cma-sandboxes` Helm chart stop that?

**Tomás:** The chart restricts the hosts a sandbox connects to and leaves alone what gets sent. Even its `fqdnGke` allowlist, on GKE with Dataplane V2, has to keep `api.anthropic.com` in `egress.fqdnGke.hosts` unless sandboxes go through a proxy.

**Priya:** A proxy is the fix, then?

**Tomás:** With two conditions. It sits outside each sandbox and forwards just that session's API calls, and every other route to the API is blocked.

**Priya:** Is there something to study?

**Tomás:** The NVIDIA OpenShell sandbox example. It's Anthropic's example for this problem and is built on a spawn script like ours. Look in `anthropics/claude-quickstarts` under `managed-agents/self-hosted-sandboxes/openshell`.